A solo developer building a podcast show-notes service reads about a Claude Platform capability she wants: an agent that revises its output until a grader approves it. The capability is marked as not yet part of the standard API, and she assumes she has to wait.

She can try it now with a beta header. On Claude Platform, beta headers open up experimental features and new model capabilities ahead of their arrival in the standard API.

The feature she found is outcomes in Claude Managed Agents, which checks work against a markdown rubric, and its header is `managed-agents-2026-04-01`. This Python SDK call shows a beta header in use. It lists the files a session produced, and the `scope_id` filter requires the header:

```python
files = client.beta.files.list(
    scope_id=session.id,
    betas=["managed-agents-2026-04-01"],
)
```